**Q: I'm putting together my first batch job and want Claude to be able to look up stock prices through my own function. How do I describe that function inside a batch request?**

Put it in the `tools` array inside that request's `params` when you call the Message Batches API (`POST /v1/messages/batches`). A function that your own code runs is called a client tool, and its definition has a `name`, a `description` (optional but strongly recommended) and an `input_schema`, which is the JSON schema for the input Claude will produce:

```json
[
  {
    "name": "get_stock_price",
    "description": "Get the current stock price for a given ticker symbol.",
    "input_schema": {
      "type": "object",
      "properties": {
        "ticker": {
          "type": "string",
          "description": "The stock ticker symbol, e.g. AAPL for Apple Inc."
        }
      },
      "required": ["ticker"]
    }
  }
]
```

Every entry in `requests` has its own `params`, so tools are defined per request.